**Decision guide: does this email agent feature need UI state?**

The email agent in `anthropics/claude-agent-sdk-demos`, a Claude Agent SDK demo, has a proposed UI State and Components Specification. It adds UI state (structured data with a state ID) and components (React views of that data) alongside the agent's existing actions and listeners. These questions help decide, feature by feature, whether to adopt it.

**Must the data outlast the session?** UI state suits data that does. It is kept in the database, so a list of expenses or tracked packages remains available in later sessions. A listener whose whole job is to star or archive an email has nothing to carry forward and can stay as written.

**Does the user need to see the data as something richer than a message?** A component suits that need, and the design permits it to appear in any of three forms: inline, as a panel or as a modal. A short confirmation can keep using `notify`.

**What happens to features that are left out?** They carry on as before. UI state is opt-in and is used only where code explicitly accesses it, for example by calling `uiState.get` or `uiState.set` on `ActionContext` or `ListenerContext`.

**Will adoption break existing handlers?** The migration path introduces no breaking changes. Current actions and listeners keep working, and the new pieces are additive. The `components` field on `ActionResult` and `ListenerResult`, for instance, is optional.

**Is a full migration required?** It is not. An implementation can adopt the system gradually and convert one feature at a time. A team could move a task board first and leave its labelling listeners unchanged.